Moving around while reviewing a skill's test results takes either the arrow keys or the prev/next buttons. Once the review is finished, every comment the user left is written to the file `feedback.json`, and the click that triggers this is on "Submit All Reviews". These controls belong to the eval viewer of skill-creator, the skill in Anthropic's claude-plugins-official GitHub repository for creating, improving and measuring skills.